While tidying a working copy, a contributor to the anthropics/sandbox-runtime repository on GitHub deletes the test certificate and key in `test/fixtures/tls-terminate/`, and he wonders how they were made in the first place. These files, `ca.crt` and `ca.key`, are the tlsTerminate test fixture CA, a test-only self-signed certificate authority. Its README records the command that generated them and says to regenerate with the same command if the files are ever lost or need rotating:

```sh
openssl req -x509 -newkey rsa:2048 -nodes -sha256 \
  -keyout ca.key -out ca.crt -days 36500 \
  -subj '/CN=srt-test-ca DO NOT TRUST/O=sandbox-runtime test fixture' \
  -addext 'basicConstraints=critical,CA:TRUE' \
  -addext 'keyUsage=critical,keyCertSign,cRLSign' \
  -addext 'subjectKeyIdentifier=hash'
```

The command writes the key to `ca.key` and the certificate to `ca.crt`, using `rsa:2048` and `-days 36500`. The `-subj` value puts "DO NOT TRUST" in the certificate's name, matching the README's rule that the key must never be trusted by anything.